A systems administrator at a research lab is planning how scientists will use Claude on a Linux compute node inside a closed network. Tomasz is drafting a list of software to fetch by hand and carry across the network boundary, and he wants to know what the node needs.

For an SSH remote session, where Claude Desktop connects to another machine over SSH, the app puts two programs on the host: the remote server and the Claude Code engine. Tomasz doesn't have to collect either one separately. When Claude Desktop on third-party (3P) is installed with the offline installer, the installed package includes copies of both programs for Linux hosts, and Claude Desktop uploads them over the SSH connection.

His list should note one limit. The offline package has no copies of these two programs for macOS or Windows hosts.